# How to report a vulnerability in anthropics/claude-tag-plugins

The GitHub repository anthropics/claude-tag-plugins holds plugins for @claude that connect the agent to common SaaS services, such as Asana, BigQuery, Confluence, Datadog and Google Drive. Each service is its own plugin. Anthropic maintains the repository, and its SECURITY.md file explains where a security finding should go.

**1. Validate the finding.** The policy's request covers "any validated vulnerability in this functionality." A researcher who suspects a flaw in one of the plugins should therefore confirm that it is real before submitting it.

**2. Submit it through HackerOne.** Anthropic's security program is managed on HackerOne, and SECURITY.md asks that reports go through the HackerOne submission form at this address:

```
https://hackerone.com/4f1f16ba-10d3-4d09-9ecc-c721aad90f24/embedded_submissions/new
```

**3. Read the bounty guidelines on the program page.** SECURITY.md has a heading for the Anthropic Bug Bounty but does not list the rules itself. It says that the Bug Bounty Program Guidelines are defined on Anthropic's HackerOne program page, which has a different address from the submission form:

```
https://hackerone.com/anthropic
```

The policy also states Anthropic's position toward people who do this work. In its words, "The security of our systems and user data is Anthropic's top priority." Anthropic adds that it appreciates the work of security researchers acting in good faith in identifying and reporting potential vulnerabilities.